# Red-Pen Edit: Trimming Memory Instructions From a Travel Planner's Prompt

A trip-planning application calls `claude-opus-5-6` on the Claude API with `tools=[{"type": "memory_20250818", "name": "memory"}]`. The memory tool lets Claude save files under `/memories` and read them in later conversations. The team's draft prompt has three lines about memory:

```text
A. Before you answer, look in your memory folder for earlier progress.
B. Keep the memory folder neat.
C. Only write down information relevant to trip planning in your memory system.
```

**Line A: cut.** It duplicates something the platform sends. As soon as the tool is in `tools`, the API adds its own instruction to the system prompt, headed "IMPORTANT: ALWAYS VIEW YOUR MEMORY DIRECTORY BEFORE DOING ANYTHING ELSE." The first step under that heading reads "Use the `view` command of your `memory` tool to check for earlier progress." The developer doesn't have to send any of it.

**Line B: hold back.** Organization is covered in the tool description that Claude already receives. A reminder is worth adding only after the team has seen cluttered files. At that point, this more specific note is the one to add:

```text
Note: when editing your memory folder, always try to keep its content up-to-date, coherent and organized. You can rename or delete files that are no longer relevant. Do not create new files unless necessary.
```

It gives Claude a goal, permission to rename or delete stale files, and a brake on new ones.

**Line C: keep.** Restricting what gets saved to a topic is an optional form of guidance, and only the team knows which topic its product needs.